**Q: New to the Claude API. I want Claude to be able to call a function in my app. Where do I describe that function, and what fields does it need?**

Put it in `tools`, a top-level parameter of the API request, which is where client tools are specified. A tool you write yourself is called a user-defined tool, and its definition has these parts:

- `name`: what the tool is called.
- `description`: detailed plain text explaining what the tool does, when Claude should use it, and how it behaves.
- `input_schema`: a JSON Schema object that lays out the parameters the tool expects.
- `input_examples`: optional, an array of sample input objects that demonstrate usage to Claude.

Of these four, only `input_examples` is marked optional.